While deploying a fleet-maintenance dashboard, a developer needs her server to check that incoming agent notifications are authentic. She has a secret for that check but sees no argument for it in the verification call, and she is about to paste it into a Java constant.

With Claude Managed Agents, those notifications are webhooks, and the Java SDK verifies them with `client.beta().webhooks().unwrap`, in the `beta()` namespace. A client built with `fromEnv()` reads the signing secret from the environment variable `ANTHROPIC_WEBHOOK_SIGNING_KEY`. She sets that variable in the deployment and builds the client this way:

```java
import com.anthropic.client.okhttp.AnthropicOkHttpClient;

// reads ANTHROPIC_WEBHOOK_SIGNING_KEY for webhook verification
var client = AnthropicOkHttpClient.fromEnv();
```

The same `fromEnv()` call resolves API credentials separately, from `ANTHROPIC_API_KEY`, `ANTHROPIC_AUTH_TOKEN` or an `ant auth login` profile.